**Estimating in tokens gives only an approximate answer**

Roughly 25,000 tokens is a handy sense of scale, but Claude Managed Agents does not count tokens when deciding whether a tool result is too large. It counts characters, and the line is crossed above 100,000 of them. The rule holds whether the result came from a built-in agent tool such as `grep` or from an MCP (Model Context Protocol) tool, and nothing has to be configured. Crossing the line triggers large tool output offloading, which puts the result in a sandbox file that the agent can `read`.